**Q: Will parts of the openshell-policy example in claude-quickstarts become unnecessary as OpenShell matures?**

That is the plan. OpenShell's RFC 0002, "Agent-Driven Policy Management", plans pieces that openshell-policy builds for itself today, and the reference's architecture document says to prefer the upstream one as each ships:

- The organization ceiling and the `trusted_agent_within_ceiling` approval mode would replace the ceiling proof in `grow` (the step that decides an agent's access proposals) and approving through the gateway API.
- `ephemeral_lease` durability would replace part of `shrink` (the step that removes unused grants), namely automatic expiry of session grants.
- `promoted_policy_artifact` would replace the write path of `promote`, which turns what sessions used into a policy diff.

These are planned RFC features, to be adopted once OpenShell delivers them.